Desktop Commander's listing on the Claude marketplace names four main uses for the extension. The first is building from scratch, meaning creating features and applications with simple commands. The second is managing development environments, which covers setting up servers, configuring systems and handling processes. The third is managing context and documentation by keeping track of project details and technical specifications. The fourth is exploring existing codebases and projects to navigate and understand complex repositories.